The release to install for Claude API version `2026-10-21` depends on the language. C# has the highest number: the `Anthropic` package adopts the new API version at 13.0.0. Java's comes at 3.0.0 of the `com.anthropic:anthropic-java` artifact. TypeScript and PHP share 1.0.0, for `@anthropic-ai/sdk` and `anthropic-ai/sdk` respectively. These upgrades do not apply to Amazon Bedrock calls to models numbered 4.6 or lower, as Bedrock makes `2026-10-21` available only for Claude 4.7 and later models.